Several kinds of question suit a renewal-briefing agent working on mock accounts: which of four upcoming renewals needs attention first, whether Azurite Clinical Networks (A-3340) can be salvaged or is likely to churn, and what the upsell play is for Glasswick Content Works (A-1908). The default request asks for a briefing on Pelledryn Data Sciences (A-2201) ahead of Friday's renewal call. All four are suggested test prompts for the Account Intelligence breakout in Anthropic's `anthropics/agent-sdk-workshop`.